Being too old and carrying the wrong claims are separate reasons for Anthropic to refuse a JWT during a Workload Identity Federation exchange, though both return `401 authentication_error`. For age, the limit is 30 seconds of skew past the `exp` claim, and the checks are whether the identity provider is projecting fresh tokens and whether the Anthropic SDK is rereading the file. For claims, decode the token and compare it with the federation rule's `match` block, remembering that case matters in `subject_prefix` and that `audience` must match an element exactly.